Gustavo has just become an Owner of a construction firm's Claude Enterprise organization. His first request from the site managers is to stop Anthropic's emails about features and offers, and he wants to know how to undo it later.

Owners, Primary Owners, and members whose custom role includes Owner access can do this with **Email updates from Anthropic**:

1. Go to **Anthropic support and updates**. Some organizations call this section **Anthropic updates**.
2. Find **Email updates from Anthropic**.
3. To stop the emails, turn the switch off, then select "Turn off" in the dialog.

Reversing it is shorter: Gustavo turns the switch on, and there is nothing to confirm. Changes can take some time to take effect, so site managers may still receive an email for a while. If the switch is missing, he should contact Support, since not every Enterprise organization has the setting.